Given only the ID `cse_01WpQrStUvXyZaBcDeFgHjK6`, a developer building an internal reviewer console for a shipping company needs to load the cloud Cowork conversation behind it. The Compliance API has a read-only endpoint for this job: a GET on the remote session's `messages` path returns its transcript.

```bash
curl --fail-with-body -sS \
  "https://api.anthropic.com/v1/compliance/apps/sessions/remote/cse_01WpQrStUvXyZaBcDeFgHjK6/messages" \
  -H "x-api-key: $ANTHROPIC_COMPLIANCE_ACCESS_KEY" \
  -H "anthropic-version: 2026-10-21"
```

The Compliance Access Key goes in the `x-api-key` header and must carry the `read:compliance_user_data` scope. That key and scope are the same ones the chat, file and project endpoints use, so a console that already reads chats needs no new credential. Access is limited to Claude Enterprise organizations, and coverage of some products is in beta. An Admin API key (`sk-ant-admin01-...`) doesn't work here: a request authenticated with one returns 403 Forbidden.